Amazon Bedrock, as distinct from Amazon Bedrock (bedrock-runtime), supports progress updates on five models. Through the Messages API, the beta covers Claude Fable 5.1, Claude Mythos 5.1, Claude Fable 5, Claude Opus 5.5 and Claude Sonnet 5.5. Progress updates are short notes that Claude writes between tool calls, shown by setting `thinking.display` to `"updates"`.